Manual extended thinking, set in the Claude API with `thinking: {type: "enabled"}`, can't be combined with forced tool use. Forced tool use means `tool_choice` type `tool` (a tool the developer names) or `any` (a tool Claude picks), and a request that pairs either type with manual extended thinking returns an error. Adaptive thinking has no such conflict and works with both types. This distinction matters only on models that accept forced tool use, such as Claude Opus 5. Claude Opus 5.6 and 5.5, Sonnet 5.6 and 5.5, Fable 5.2 and 5.1, and Mythos 5.2 and 5.1 reject it under any thinking setting.